**Q: I opened claude.ai/analytics to check our API spend. Wrong place?**

Yes. The Analytics dashboard at https://claude.ai/analytics is for a Claude Enterprise organization, and it shows how people use Claude.

Building with the Claude API happens in a Claude Console organization, and the Claude Console has two pages that show what that organization uses and spends:

- Usage page: https://platform.claude.com/spending/api-usage
- Cost page: https://platform.claude.com/spending/cost

A company that has both kinds of organization looks in both places: the Console's Usage and Cost pages for the Claude Console organization, and the Analytics dashboard in claude.ai for the Claude Enterprise organization.